**Q: If I add a lot of skills to Claude Code, does all their text get loaded into context as soon as I open a session?**

No. Skills in Claude Code load on demand. When a session begins, Claude sees each skill's description, but the full content of a skill enters the context window only when that skill is actually used. The context window is the space that holds your conversation history, file contents, command outputs and loaded skills, and it fills up as you work. A skill that never gets used in a session therefore contributes its description rather than its whole body. To check what is occupying space at any moment, run `/context`.